**`BetaManagedAgentsSessionUsageEvent`**

The session usage event, `BetaManagedAgentsSessionUsageEvent`, appears in the Managed Agents (beta) session event stream of the Claude API, served by `GET /v1/sessions/{session_id}/events/stream`. It is a snapshot emitted periodically, and it reports two things about the session: its cumulative usage and its tracked list cost. Because the usage is cumulative, each snapshot covers the session so far.